**Worked example: when does `word_count` arrive?**

An application streams Claude API responses and offers a tool for saving articles. The tool's arguments have this structure:

```json
{
  "abstract": "This paper presents a novel...",
  "meta": {
    "word_count": 847,
    "review": "This paper introduces QuanNet..."
  }
}
```

**Default streaming.** The Anthropic API buffers and validates by top-level key, and this structure has two: `abstract` and `meta`. The API collects chunks until `abstract` is finished, checks it against the schema and sends those chunks together. It then repeats the process for `meta`. Because `word_count` is nested inside `meta`, the value 847 stays in the buffer until the entire object, including `review`, is complete.

**Fine-grained tool calling.** With `eager_input_streaming` set to `True` on the tool, API-side validation is off and chunks are forwarded as they are generated. The application might receive `word_count` much earlier, while the rest of `meta` is still being written.

**If the value is malformed.** Suppose the arguments contain `"word_count": undefined`. Under default streaming, validation catches the error and may wrap the problematic value in a string, so the application could receive something that does not match the schema it expects. Under fine-grained tool calling, the invalid JSON is left for the application's own code to handle.

**Choosing for this application.** Fine-grained tool calling deserves consideration if the interface must show live progress on the article's fields, if work should start on partial results right away, or if the wait for `meta` degrades the user experience, provided the developer is comfortable writing robust JSON error handling.